A junior in-house lawyer writes that the board "approved the transaction" and considers the job finished. A colleague asks what a buyer's counsel, reviewing company records later, would be able to learn from that sentence.

The drafting notes of the `/written-consent` skill, in the corporate-legal plugin of Anthropic's claude-for-legal repository, address this under the heading "Be precise." Their reason is that vague resolutions create problems in due diligence. The notes contrast two wordings. "Approved the transaction" is not useful. "Approved the Asset Purchase Agreement dated [date] between [Buyer] and [Company], substantially in the form attached hereto as Exhibit A" is. The second version identifies the agreement, its date, the parties and the attached form. An asset purchase is also among the major actions for which the skill recommends outside counsel review before circulation.